An operations lead at a kitchen-appliance maker plans to send a patent question to the company's usual business lawyer and wonders whether any lawyer will do.

The `/ip-legal:fto-triage` skill, part of the ip-legal plugin in Anthropic's claude-for-legal repository, addresses this in the message it has Claude show to non-lawyer users. According to the skill, US patent work requires a registered patent attorney or patent agent, and not every lawyer is registered. The USPTO Office of Enrollment and Discipline maintains a directory, so the operations lead can look there to find a registered practitioner. If the appliance will also be sold abroad, the skill points to the relevant patent office register for other jurisdictions and gives the EPO and the UK IPO as examples. The triage itself only surfaces potentially blocking patents, and patent counsel still has to evaluate them.